When a homework helper enters quiz mode, its developer wants to take away the calculator and explain the new rule at the same moment.

One message does both with mid-conversation tool changes in the Claude Messages API, a beta on models that support mid-conversation system messages, such as claude-opus-5-6. It needs the `inline-tools-2026-09-15` or `mid-conversation-tool-changes-2026-07-01` beta header. The `tool_addition` block (offers a tool) and `tool_removal` block (withdraws one) belong in the `content` array of a `role: "system"` message, on their own or next to `text` blocks:

```json
{
  "role": "system",
  "content": [
    {"type": "text", "text": "Quiz mode has started."},
    {"type": "tool_removal", "tool": {"type": "tool_reference", "name": "calculator"}}
  ]
}
```

Here `calculator` is declared in `tools`. The change holds from that position onward. The message has to follow the usual placement rules for mid-conversation system messages, and it cannot come directly after a paused turn.